**Nothing in `data` for Security posture. Bad setup or just quiet? How do I prove it either way?**

It may just be quiet. The Compliance API Activity Feed contains Security posture changes only from the time it began recording these activities for your organization, so an empty `data` array is a valid response. It stays empty until someone makes or changes an attestation, a person's recorded statement about a security control.

To test the setup:

1. Confirm that your organization has these activities.
2. Have someone attest to a control.
3. Wait a while.
4. Send the same request to `GET /v1/compliance/activities` again, filtered with `activity_types[]=org_security_control_attestation_updated`, and look for the new activity.